After updating Claude Code, a site reliability engineer named Rafael notices new approval requests. Container commands aimed at a remote machine now stop and ask him, and so do some commands that merely identify file types. Both used to run straight through.

Claude Code 2.1.214 (July 18, 2026) introduced both prompts. It added permission prompts for `docker` commands, including the Podman `docker` shim, that carry daemon-redirect flags, which point the command at a different daemon: `--url`, `--connection`, `--identity`, and Podman's remote mode. Such commands previously ran without a prompt.

The release also changed `file` commands that use `-m`/`--magic-file` or `-f`/`--files-from` to require permission instead of being auto-allowed as read-only. When Rafael sees a prompt on one of these commands, the flag is the reason, and he reviews the command before approving it.